A high school history teacher likes how Claude helps with her planning and wonders whether she can hand out logins so her seniors can draft essays with it. Claude for Teachers does not support that. The offering is for educators only, and it has no student accounts.

One of her seniors is over 18 and asks about using Claude on his own. His use would fall under Anthropic's Consumer Terms of Service, not the K-12 terms. The same is true for the teacher herself when she uses Claude outside her work as an educator, for instance to plan a family trip.

If her district has set up a Claude for Teachers organization, what she does within that organization is governed by the K-12 terms the district accepted.